**Which Claude models support Agent Skills? I thought only Opus could use them.**

Support is much wider than Opus. Agent Skills, the packaged capabilities that Claude uses automatically when relevant, work with these model IDs:

- **Fable:** `claude-fable-5-2`, `claude-fable-5-1`, `claude-fable-5`
- **Mythos:** `claude-mythos-5-2`, `claude-mythos-5-1`, `claude-mythos-5`, `claude-mythos-preview`
- **Opus:** `claude-opus-5-6`, `claude-opus-5-5`, `claude-opus-5`, `claude-opus-4-8`, `claude-opus-4-7`, `claude-opus-4-6`, `claude-opus-4-5-20251101`
- **Sonnet:** `claude-sonnet-5-6`, `claude-sonnet-5-5`, `claude-sonnet-5`, `claude-sonnet-4-6`
- **Haiku:** `claude-haiku-5-5`, `claude-haiku-4-5-20251001`

That is 20 models across five families. Two of the IDs include a date suffix, `claude-opus-4-5-20251101` and `claude-haiku-4-5-20251001`, while the other 18 do not.